Higher sales productivity, a boosted pipeline, and visibility and predictability for leaders who need to grow revenue at scale are the three results claimed on one plugin page in the Claude marketplace. The page attributes all three to a single approach, "embedding agentic AI across every revenue workflow." The platform credited with them is Outreach, which the same listing describes as an end-to-end AI Revenue Platform.